Single-label classification means that each input receives exactly one category, and Anthropic's example ticket routing prompt for Claude works this way. Right after listing the valid intents (the category labels), the prompt states the rule:

```text
A request may have ONLY ONE applicable intent. Only include the intent that is most applicable to the request.
```

Where a ticket could fit more than one label, Claude is instructed to output the best fit and leave the others out.